"Automatically approve" is the mode in which the Claude in Chrome side panel starts. In this mode, Claude works continuously, reviews each action for safety, and pauses to ask the user when something needs approval. The user can switch to a different mode, and the side panel keeps that choice for future sessions. Claude in Chrome is a browser extension for paid plans and is still risky even with Anthropic's safety classifiers.